`default_config` and `configs` combine in the Claude Managed Agents toolset `agent_toolset_20260401` to enable all built-in tools apart from the two web tools. Here `default_config` turns everything on with the `auto` permission policy, under which the server evaluates each call, and `configs` then disables `web_fetch` and `web_search`.

```json
{
  "tools": [
    {
      "type": "agent_toolset_20260401",
      "default_config": { "enabled": true, "permission_policy": { "type": "auto" } },
      "configs": [
        { "name": "web_fetch", "enabled": false },
        { "name": "web_search", "enabled": false }
      ]
    }
  ]
}
```